**`container` as a required value after a pause**

`container` appears in a paused programmatic tool calling response as an object whose `id` names the code execution container holding Claude's code. The feature needs code execution version `code_execution_20260120` or later. On the request that returns your tool result, that ID is mandatory: the Claude API rejects a continuation with pending programmatic calls if it has no container ID. The Python SDK accepts it as an argument to `client.messages.create`, which reuses the container.

```python
response = client.messages.create(
    model="claude-opus-5-6",
    max_tokens=4096,
    container="container_xyz789",  # Reuse the container
    messages=messages,  # full history plus the tool result
    tools=tools,  # same array as the original request
)
```